**Q: Getting `429` from the Claude for Government gateway on chat and token-count calls. Why, and does Claude Code handle it?**

One cause dates from Claude for Government release 2026.11.06.1. As a breaking change, the gateway began answering chat requests and token-count requests with `429` and `Retry-After` when too many very large requests are in progress. Claude Code retries on its own, so members using it don't need to resend. If your own code calls the gateway, have it handle the `429`: read `Retry-After`, wait accordingly, and send the request again.